**Review: a pull request that adds an eval to a Claude app**

*The change uses the `/claude-api build-eval` workflow to add an eval to an application built on the Claude API. It deletes the team's existing harness script and scoring function, commits a sample of production logs, generates extra cases from the system prompt, and saves the incumbent model's answers as expected outputs for a migration test.*

**On deleting the harness.** Please restore it. The scaffold is not meant to replace a harness that already runs the app over inputs. Add a thin adapter that emits `results.jsonl` and `traces/` as `report/SCHEMA.md` defines them, since the report needs only that contract.

**On rewriting the scoring function.** Wrap the existing one. Pieces that exist get reused, and we build only what is absent.

**On the committed logs.** I see no note on whether a retention policy or PII applies. If one does, choose among storing identifiers and fetching real inputs at eval time, having the data owner anonymize a sample, or using reviewed synthetic rewrites that keep shape and difficulty. Data that we cannot keep gives us an eval that we cannot re-run next quarter, and a repeatable synthetic eval beats that.

**On the generated cases.** These were invented from the prompt alone. Collect three to five real examples and a sentence on what makes a case hard, then generate variations of those.

**On the expected outputs.** They come from a model under comparison, so reference-match scoring, which checks outputs against stored answers, will reward imitating the incumbent. Switch to a rubric or a pairwise judge, or have a person verify a sample first.